**Telling Claude Desktop where your Vertex AI models run**

An administrator connecting Claude Desktop on 3P to Google Cloud's Agent Platform (formerly Vertex AI) has to state which GCP region hosts the organization's Vertex AI Claude models. That value goes in the string key `inferenceVertexRegion`. Organizations that reach Google Cloud through Private Service Connect have a second value to supply, the endpoint itself, and it belongs in the string key `inferenceVertexBaseUrl`. Without Private Service Connect, the base URL is optional. Version 1.2581.0 of the app introduced the two keys.